When you work out how much capacity a workload will have on `claude-opus-5-6`, don't count on an existing commitment to supply it. Anyone with a commitment who moves Messages API traffic to Claude Opus 5.6 from Claude Opus 4.1, 4.5, 4.6, 4.7 or 4.8 should draw up a capacity plan that excludes Priority Tier. Those five Opus versions are the starting models for which this step is listed.